To have Claude work on a particular codebase, you first point it at the repository. Terminal users move into the project folder with `cd` and then run `claude`. People who prefer an app open Claude Desktop, go to its Code tab, and select the repo there. Both paths lead to Claude Code, Anthropic's AI coding agent, working on that repository.